A backend developer has built a new internal search server and wants Claude to reach it alongside the existing ones. The credential used for the original install was revoked long ago, and he is about to ask an administrator for another.

He can skip that request. His team runs MCP Tunnels (private beta) on Kubernetes to connect Claude to MCP servers in a private network. Config changes to its Helm deployment, such as routes, replicas or NetworkPolicy, need no Tunnels API token, because the setup Job is skipped on upgrades unless `api.token` is passed.

He adds a route under `gateway.config.routes` in the complete `values.yaml`, mapping a subdomain prefix to the new server's URL, and upgrades with the chart version pinned:

```shell
helm upgrade mcp-tunnel \
  oci://us-docker.pkg.dev/anthropic-public-registry/charts/mcp-tunnel \
  --version 0.1.0 \
  -n mcp-tunnel \
  -f values.yaml
```